"Specialize" is one of the Pólya moves in `solver_heuristics.md`, the file of heuristics for solver subagents in Anthropic's math-olympiad plugin. If the given problem resists solution, the solver should work out n=3, n=4 and n=5 by hand, since "The pattern is often the proof." The advice carries a warning: testing has to go past the first nontrivial case, because cases with n≤3 may be degenerate.